After Lena edited a contract-formatting skill for her firm's Word users, newly opened Claude panes stopped offering it. The firm deploys the Claude for Microsoft 365 add-in on Vertex AI and publishes admin-provisioned skills from a bootstrap endpoint, where each entry carries a `sha256`, the SHA-256 of the skill file.

The OpenTelemetry warning record `Bootstrap skill failed to load` tells her which checksum problem she has. With `reason` set to `sha256_mismatch`, the file does not match the entry's `sha256`. Here "the file" is either the downloaded file or the decoded bytes of the entry's inline `content`. The add-in refuses a downloaded file that doesn't match, so Lena must update the `sha256` whenever the file changes. With `sha256_malformed`, the value itself is the wrong shape: it is not 64 hexadecimal characters, and she needs to supply the full hash in that form.